# Worked example: self-hosted Claude Managed Agents on Kubernetes with Foundry

A team runs a self-hosted Claude Managed Agents server on Kubernetes with `store.backend: postgres`, and reaches its Foundry resource through a proxy. On Kubernetes, the settings are the `server.config` value of the server Helm chart.

**Address.** By default, the `foundry` provider calls `https://<resource>.services.ai.azure.com/anthropic`, with the name in `inference.foundry.resource` (`CMA_INFERENCE__FOUNDRY__RESOURCE`). Because the team uses a proxy, it sets `inference.foundry.base_url` (`CMA_INFERENCE__FOUNDRY__BASE_URL`) instead and leaves the resource name unset. Only one of the two should be set, and the URL ends in `/anthropic`.

**Deployment names.** `inference.model_id_overrides` translates a model ID into the exact ID that the provider expects. On `foundry`, the target is a deployment name. The setting also works with `bedrock` and `vertex`, and has no environment variable.

```yaml
inference:
  provider: foundry
  foundry:
    base_url: "https://proxy.example.com/anthropic"
  model_id_overrides:
    "<model-id>": "<deployment-name>"
```

**Encryption key.** One engineer proposes `store.allow_unencrypted_credentials: true`, which lets a server start without `store.credentials_encryption_key` and store credentials in plain text. The team's database was first set up with a key, and a database that has ever had one still needs one. The other cases that need a key despite the setting are a Docker Compose deployment, a set `git.allowed_hostnames`, and OAuth credentials stored without a secret manager.

The team therefore keeps the key in the `CMA_STORE__CREDENTIALS_ENCRYPTION_KEY` entry of the Secret that holds the server's keys. That entry is mandatory on Kubernetes, even for deployments that leave it empty. The team also keeps a second copy, because the encrypted credentials are lost if the only copy of the key is lost or overwritten.